Security control attestations can end automatically, without an administrator removing them, and the Claude Compliance API feed has a value for that case. The record is not an exact timeline: it may come later than the change that actually ended the attestation, and some changes that could end an attestation had no such record after them. In `GET /v1/compliance/activities`, look for `org_security_control_attestation_updated` activities whose `action` is `lapsed`.